**`cma-with-egress`: when is it required?**

You need it when two conditions hold on self-hosted Claude Managed Agents: you built your own sandbox image, and you use the egress gateway. In that case the image has to start the worker through `cma-with-egress`.

Don't confuse it with `cma-egress`, which is the gateway itself. That proxy ships in the release archive, stands between your sandboxes and the internet, and is off by default. People turn it on to use environment variable credentials, which the server accepts only while the gateway is on.